Claude-Agent shows up inside an otherwise normal browser User-Agent header when an Anthropic-hosted browser is completing a task for a user of a Claude product such as Claude Duet. An example header reads:

```
Mozilla/5.0 (X11; Linux x86_64) AppleWebKit/537.36 (KHTML, like Gecko; compatible; Claude-Agent/1.0) Chrome/154.0.0.0 Safari/537.36
```

This string is only an illustration. The parts other than the Claude-Agent token can change.